Mei, a graduate student who writes simulation code, has just pressed Enter on a command meant to attach an outside server to her account. She expected a new browser tab. What she sees is a link in her terminal, and she wonders whether something failed.

A printed link is one of the two expected outcomes. The command she ran in Claude Code was `claude mcp add --web`, given a name and an https:// address. It adds a remote MCP server to a claude.ai account as a connector, and the last part of that process takes place on claude.ai. According to the claude.com changelog entry of Dec 3, 2026, Claude Code usually opens claude.ai in the browser after the command runs, or it prints a link. Mei opens the link and finishes adding the connector on claude.ai.